The database of a warehouse-inventory chatbot now holds a connection ID for a distributor, but the engineer wants evidence from Anthropic's side that the distributor's Claude organization is really attached before charging anything to it.

For Linked billing (Claude Platform OAuth, beta), the Claude Console offers two checks. On your User profiles page, the user profile that represents the distributor should display **Linked**. That status is visible only to members with the Admin role, so an engineer with another role needs an Admin to look.

Next, open your OAuth app's **Overview** tab. The distributor should appear under **Linked customers**, and the connection ID there should match the `connection_id` that your back end stored from the code exchange, the step that trades the approval code for tokens. Being linked doesn't prove who paid for a request; checking the bill in the Console is a separate step.